`--output-format=stream-json` is the option that gives Claude Code's print mode, the non-interactive mode selected with `-p`, streaming output. It arrived in version 0.2.66.

```bash
claude -p --output-format=stream-json
```

Print mode was extended in version 1.0.17, which began emitting messages from sub-tasks. Those messages can be found by looking for the `parent_tool_use_id` property.